To carry thinking forward in recent turns after older ones are summarized, a developer on a Claude model with preserved thinking has one workable method out of three. A homemade summarizer won't do it, as the thinking fails the prefix check. The Claude API's beta threshold compaction doesn't retain it either. That leaves compaction on demand, also in beta, provided its specific conditions are met.